**Q: My notes say the C# SDK has nothing for running Claude Managed Agents sandboxes yourself, and nothing for deployments. Still accurate?**

Your notes are out of date on both points. The Anthropic C# SDK added support for self-hosted sandboxes in Claude Managed Agents in version 12.22.0, released on 2026-05-19, and that release included sandbox helpers in the client. Three weeks later, version 12.29.0 (2026-06-09) added support for Managed Agents deployments and for environment variable credentials.

If you only need self-hosted sandboxes and their helpers, 12.22.0 is the release that introduced them. If you also need deployments or environment variable credentials, move to 12.29.0 or later, since versions 12.22.0 through 12.28.0 came before those two additions.